**Style guide: labels that tell Claude what lies behind them**

Much of an Agent Skill's main file, `SKILL.md`, consists of pointers to other files that Claude loads as needed. Anthropic's example Skills attach a short label to each pointer, and five conventions can be drawn from them.

**Label links by topic.** The recommended one-level-deep layout keeps basic usage in `SKILL.md` and names each additional subject:

```markdown
**Advanced features**: See [advanced.md](advanced.md)
**API reference**: See [reference.md](reference.md)
**Examples**: See [examples.md](examples.md)
```

The layout to avoid is a chain of bare links, from `SKILL.md` to `advanced.md` to `details.md`, with the real information at the far end.

**Label links by condition when few requests need them.** The DOCX example writes `**For tracked changes**: See [REDLINING.md](REDLINING.md)` and `**For OOXML details**: See [OOXML.md](OOXML.md)`. Claude reads these files only if the user needs those features.

**List keywords beside domain files.** The BigQuery Data Analysis example pairs "Revenue, ARR, billing" with `reference/finance.md`, "Opportunities, pipeline, accounts" with `reference/sales.md`, "API usage, features, adoption" with `reference/product.md` and "Campaigns, attribution, email" with `reference/marketing.md`. Commands such as `grep -i "pipeline" reference/sales.md` follow for locating a specific metric.

**Expand broad entries in a table of contents.** The sample for an API reference file reads "Core methods (create, read, update, delete)" and "Advanced features (batch operations, webhooks)". Its other entries cover authentication and setup, error handling patterns and code examples.

**Name the script or file on each checklist line.** The PDF form filling workflow has `- [ ] Step 1: Analyze the form (run analyze_form.py)` and `- [ ] Step 2: Create field mapping (edit fields.json)`. Complete commands, such as `python scripts/fill_form.py input.pdf fields.json output.pdf`, are saved for the detailed step sections below the checklist.